**Which research databases does Anthropic's law school clinic plugin connect to?**

Two of them. Claude for Law School Clinics, the `legal-clinic` plugin in Anthropic's claude-for-legal repository, has legal research connectors for CourtListener and Descrybe. CourtListener supplies Free Law Project's U.S. court opinions and PACER dockets. Descrybe supplies primary-law search, citation lookup and quoted-language verification. The README describes these connectors as more than data sources: a citation retrieved through either one is tagged with its source and can be traced back, which separates a verified citation from one you still have to check yourself.